An agent's Claude API call might carry a system prompt, a set of tool definitions, a screenshot, a document and several tool results inside `messages`, and then yield extended thinking followed by an answer. None of these items is exempt. The request's contents and the turn's generated output are added up against one limit, the model's context window.